Two thinking `display` values have been tried on a wedding venue finder built on `claude-fable-5`, and neither gave the status feed its developer pictured. With `"summarized"` the feed mixed in the agent's deliberation, and with `"titles"` it showed only headings.

Both results match how the Claude API treats progress updates, the notes Claude Fable 5 writes as `thinking` blocks between tool calls. Under `display: "summarized"`, update blocks contain text, but nothing distinguishes them from reasoning blocks, so the app has no marker to filter on. Under `display: "titles"`, an update block carries at most one thinking title.

For a feed made only of these notes, the fitting value is `display: "updates"`, sent with the `thinking-display-updates-2026-08-18` beta. In that mode any `thinking` block with text is an update.